A project with both raw-response and streaming-response calls has to revise only one of the two groups when it moves from 0.x to 1.x of the `anthropic` Python SDK. The `.with_streaming_response` calls can be left exactly as written. The `.with_raw_response` calls are the ones affected, since their result type changed to match what the streaming accessor already used. In 0.x the raw accessor produced a `LegacyAPIResponse` on sync and async clients alike. From 1.x on, the object is an `APIResponse` when the client is sync and an `AsyncAPIResponse` when the client is async.

```python
# 1.x, sync client: an APIResponse
raw = client.messages.with_raw_response.create(...)
```